**Q: Does Ramp only use AI agents to write code, or do they show up elsewhere too?**

They show up well beyond code writing. In an Office Hours conversation with Boris Cherny, creator of Claude Code at Anthropic, Ramp CTO Rahul Sengottuvelu said Ramp had "implemented agents at pretty much every part of our business," and especially in the engineering lifecycle. He listed the stages: coming up with ideas, figuring out where the bugs are, getting notified about problems in logs and systems, writing the code, reviewing it, and sometimes checking after deployment how it is doing in production. Ramp had tried to build systems along that whole stack, he said, and had also looked at it from a security angle, trying to find bugs and other issues.